**Installing a local manifest for the Claude Office add-in**

To get a local manifest into Office for debugging, an admin needs only the path to the file; the add-in's `<Id>` is read out of the manifest automatically. Installation happens by writing files or registry values directly, not by calling `office-addin-dev-settings`. Anthropic's claude-for-msft-365-install plugin supplies one script per operating system for this. On a Mac the command is `./scripts/sideload-addin.sh ~/path/to/manifest.xml`, and on Windows it is `.\scripts\sideload-addin.ps1 C:\path\to\manifest.xml`.